**I've already written logic that reads `sources.guest_policy` on the Claude Tag Slack channel data source. My guess is that `sources.model` and `sources.reply_mode` are shaped the same way, so I could reuse it. Is that right?**

Yes. In the Anthropic Terraform provider's `anthropic_beta_claude_tag_slack_channel` data source, `sources.model` and `sources.reply_mode` have an identical nested schema, and it matches the one under `sources.guest_policy` and `sources.instructions`. The `sources` attribute records which settings level each value in `settings` comes from, and all four members expose the same six read-only levels: `default`, `slack_channel`, `slack_default`, `slack_grid_channel`, `slack_parent_channel` and `slack_workspace`. The fields inside each level match as well. The provider is in public beta, so breaking changes may require updates to your configuration.